**Briefing: the Azure Skills plugin**

Azure Skills is a plugin listed in the Claude plugin marketplace, at claude.com/marketplace/plugins/azure-skills. It provides an integration with Microsoft Azure through MCP, the Model Context Protocol. The listing describes it in one line as a "Microsoft Azure MCP integration for cloud resource management, deployments, and Azure services."

*Scope.* That description names three areas. The first is cloud resource management, the second is deployments, and the third is Azure services.

*What a user can do.* The listing pairs those areas with three activities. According to it, a person using Azure Skills can manage their Azure infrastructure, monitor applications and deploy resources. Two of these activities correspond closely to the named areas: managing infrastructure goes with cloud resource management, and deploying resources goes with deployments. Application monitoring appears only in the list of activities.

*Where the work happens.* Claude Code is the place the listing gives for all three activities. Its wording is that they are done "directly from Claude Code."

*Whose claims these are.* The capabilities above come from the plugin's own marketplace listing, which is the basis both for the label of Microsoft Azure MCP integration and for the statement that infrastructure management, monitoring and deployment can be handled from Claude Code.